Some questions call for many web searches, several sources compared against each other, and a written answer that cites where its claims came from. Claude Code has a workflow for that sequence: it spreads searches across the web, retrieves and cross-checks what comes back, and ends with a cited report. The command that starts it is `/deep-research`, followed by the question you want researched.